**`keybindings.json` in agent view (Claude Code v2.1.257)**

`keybindings.json`, the user's key binding configuration for Claude Code, began to govern three agent view keys in v2.1.257. `Ctrl+S` followed the `agents:switchView` action and `Ctrl+T` the `agents:togglePin` action, both in the `Agents` context. `Ctrl+G` followed the `chat:externalEditor` binding, which lives in the `Chat` context. Before that release, agent view ignored the file and these keys were fixed. Agent view, opened with `claude agents` to manage background sessions, is in research preview, so its keyboard shortcuts may change.